The Zoom Meeting SDK is the option for embedded meetings in the guide "Meeting Links vs Embedding (REST `join_url` vs Meeting SDK)", part of the partner-built Zoom plugin for Claude. The guide gives two situations that call for it: you must embed a meeting inside your app, or you need SDK-level control over the experience. The alternative it is weighed against is `join_url`, the meeting link that sends a user to the Zoom client or Zoom web client.